pyserial is bundled with the m5-onboard skill of Anthropic's cwc-makers plugin as a pinned version 3.5 under `onboard/scripts/vendor/`. It is BSD-3-Clause licensed, about 500 KB, pure Python, and the same tree on macOS, Linux and Windows. Every script that imports `serial` makes this call before its first third-party import:

```python
vendor_path.ensure_on_syspath()
```

The call prepends `scripts/vendor/` to `sys.path`, so the vendored copy resolves whatever the user has installed system-wide. Port enumeration and REPL I/O therefore work on a fresh clone with no pip step.